# Troubleshooting Claude Tag: the repository isn't configured

**Symptom.** You ask Claude Tag, in Slack, about a GitHub repository such as `acme/data-pipeline`, and Claude replies that the repository isn't configured.

**Cause.** The repository wasn't granted for this channel. In Claude Tag, an admin grants each repository to the channels that need it, and questions about its code work only there. A prompt that succeeded in one channel can fail in another channel that has no grant.

**Check what the channel has.** Post this message:

```text
@Claude what can you access from this channel?
```

The reply shows the channel's connections and lists the repositories the channel can reach. Look for two things:

1. **The Code connection to GitHub.** Repository work requires it, because it is what lets Claude clone and read granted repositories and open draft pull requests. If the channel lacks it, an admin can add it.
2. **Your repository in the list.** If the name is absent, ask an admin to verify GitHub access.

**After the fix.** Once the grant changes, start a fresh thread instead of continuing the old one, and name the repository in the first message:

```text
@Claude in acme/data-pipeline, did the export retry behavior change recently? Find the commit that changed it, when it landed, and who wrote it.
```

**A separate setting.** Who may ask is controlled apart from the repository grant. Everyone in a granted channel can ask by default, and an admin can restrict who can use Claude.